A project manager is building a spreadsheet of every action each Claude plugin offers. For Moda, the slides and design plugin in the Claude marketplace, she has already entered the tools that start with `brand_` and `canvas_`, and she needs to know what remains. Tools are the named actions a plugin makes available to Claude. Moda lists eight more beyond its brand and canvas tools:

```
ask_expert
drive_delete
drive_organize
drive_tree
edit_apply
edit_read
export
file_list
```

Three of them share the `drive_` prefix and two share `edit_`, while `ask_expert`, `export`, and `file_list` stand alone. Added to Moda's four brand tools and twelve canvas tools, these eight complete her rows for the plugin.